How long does the ski resort's reserved capacity last? An engineer who maintains the resort's guest messaging bot has to answer that before next season's planning, and an old spreadsheet lists the term as "9 months?" with a question mark.

Nine months is not a possible term. The reservation is a Priority Tier commitment on the Claude API, capacity whose requests are prioritized over all other traffic, and its duration is 1, 3, 6, or 12 months. The spreadsheet is wrong, so the engineer should look up the term and end date in the contract.

Those four durations describe existing commitments only. Service tiers are legacy, and Anthropic has stopped selling Priority Tier commitments, so the resort cannot buy a fresh term for the winter. It can use Priority Tier until the contract end date, and it should contact Anthropic sales if it needs guaranteed capacity.